Status and data retention are two properties that Claude Platform lists for a feature. For the capability that lets Claude work through a problem ahead of its reply, the status is stable, and the zero data retention (ZDR) eligibility is "eligible", with a note that restrictions apply to Covered Models. That capability is thinking.